During a launch review, an engineering manager tells Yuki that adopting the Model Context Protocol (MCP) means security is handled for them. Yuki, who owns the integration, needs to explain what remains on the team's list.

MCP, the open protocol connecting LLM applications to external data and tools, enables arbitrary data access and code execution paths. It cannot enforce its security principles at the protocol level. The MCP specification, version 2026-07-28, therefore says implementors **SHOULD**:

1. Build robust consent and authorization flows into their applications.
2. Document the security implications clearly.
3. Put appropriate access controls and data protections in place.
4. Follow security best practices in their integrations.
5. Consider privacy implications when designing features.

Yuki can turn those five items into review tasks, since each is work for the implementing team.